**Extending a command-blocking script to skill loading in Claude Code**

A script that logs or blocks shell commands in Claude Code will not see the ones a skill runs during loading if it is registered only on `PreToolUse`. Those are injected commands, written in a skill's file as `` !`<command>` ``, and that event skips them. The fix is to keep the script where it is and also register it on a second event, `PreSkillShellCommand` (Claude Code v2.1.332 or later).